**I keep snapshots of old reports by project, and a fresh pull for November 2026 no longer matches mine. Where do I start?**

Compare your organization's total in the snapshot with the new total. Past months in a Usage and Cost Analytics API report by project or project tag (beta header `analytics-usage-cost-2026-08-24`) can change, and there are two causes to check first.

If the total changed too, usage and cost were updated later under the API's data freshness rules. The other cause is usage moving between projects, which can happen to some usage from before December 15, 2026 (UTC), a period that includes November 2026. A move leaves the organization's total unchanged, so it can't explain a different total.